An engineering manager named Tomás notices that his developers spend much of their day stepping in to correct AI agents: pasting in a chat thread, pointing to a ticket, explaining what a live service is doing. He wonders whether any tool aims to cut down that hand-holding. Unblocked, a plugin on the Claude marketplace, addresses this goal. According to its listing, Unblocked "reasons across your code, conversations, issues, docs, product, and production systems so agents can complete work correctly with less human intervention." The six kinds of source in that sentence cover the material Tomás's developers have been supplying by hand. The claim is Unblocked's own: by drawing on all of these systems, and not on the code alone, agents need people to intervene less often.